**Keeping Claude Code's auto mode from reading outside the working directories**

Before auto mode first read a file located outside the working directories, Claude Code 2.1.257 stopped and asked the user. This one-time prompt was new in the September 1, 2026 release, and it did not repeat for each later read. A user who did not want those reads could choose to block them, an option that corresponds to the setting `permissions.blockReadsOutsideWorkingDirectories`.